A museum's web editor is batching captions for 800 objects and has been pasting the same paragraph of instructions at the top of every user message.

Those instructions belong in a system prompt, which gives Claude context and instructions such as a particular goal or role. On the Claude API's beta Create a Message Batch endpoint (`POST /v1/messages/batches`), it goes in the optional top-level `system` parameter of each request's `params`, beside `messages`. It takes either a string or an array of text blocks:

```json
{
  "system": "You are a museum curator. Write captions of two sentences.",
  "messages": [{"role": "user", "content": "Bronze oil lamp with a lid"}]
}
```

The array form uses text blocks such as `[{"type": "text", "text": "You are a museum curator."}]`. Each user message now holds only the object's details.